The approval gate in design-space-explore, a skill in Anthropic's Claude for Manufacturing plugin, blocks all CAD variant generation until the engineer confirms the variant plan. That plan consists of the parameters to vary, their ranges and the resulting count. The skill describes the gate as its "one real chance to prevent a runaway job," noting that a live CAD connection generates 3,000 low-value variants exactly as easily as 30 good ones. Counts grow quickly: five parameters at five values is already 3,125 combinations.